While reading a logged API request from Claude Code, you may find text in a user message that you never typed, enclosed in `<system-reminder>` tags. With some models, the same kind of content is logged as its own message carrying the `system` role. Both are system reminders: messages that Claude Code added to the conversation to give Claude context.